**Separate icons for light and dark themes in a Claude Desktop extension**

A developer who wants one image for a light theme and another for a dark theme, or several images at different sizes, is not limited to a single icon file. MCP Bundles, the `.mcpb` archives that install local MCP servers in Claude Desktop, accept multiple icon variants. The MCPB Manifest Spec in the `modelcontextprotocol/mcpb` GitHub repository gives the variant syntax in its part on icons.